The help widget of a password manager is about to launch in France. Its developer, who calls the Claude Messages API from Python, has spent an afternoon hunting for the switch that turns on non-English replies.

There is nothing to switch on: multilingual support is always on in the Messages API, for every model. What deserves attention is the reply language. Claude infers it from the conversation, but a production application should state it explicitly, and the system prompt is the most reliable place because it keeps the instruction stable across every turn.

```python
client = anthropic.Anthropic()

message = client.messages.create(
    model="claude-opus-5-6",
    max_tokens=1024,
    system="Always respond in French, regardless of the language the user writes in.",
    messages=[{"role": "user", "content": "How do I reset my password?"}],
)

print(message.content)
```

This Python request to Claude Opus 5.6 contains no language setting. The plain sentence in `system` is what asks for French.